A grant-writing agent runs in Claude Managed Agents sessions. Its developer wants it to check difficult sections with another model, and he is searching for where to declare that helper and cap how often it is consulted.

Managed Agents sessions support an advisor, a second model that the agent can consult. It is not written as a tool definition. It is the `advisor` member of the agent's `multiagent` block, with this value:

```
{"type": "enabled", "model": ...}
```

The chosen advisor model goes in `model`. The cap he wants is not among the settings: this form has no `max_uses`, `max_tokens` or `caching` options, so none of the three belongs in the block. This differs from the beta advisor tool of the Messages API, which is declared in `tools`. The advice arrives as thread events on the session's event stream.